**Planning a support bot on Claude Haiku 5.5: cheap effort for easy turns, more for hard ones, without losing the prompt cache. Anything to watch for?**

That design works on supported platforms. Claude Haiku 5.5 lets you change effort (the setting for how many tokens it spends on a response) mid-conversation with a per-message `output_config`, and the prompt cache is preserved.

The catch is the thinking setting. With `thinking: {"type": "disabled"}`, effort can't change during the conversation: a per-message `output_config.effort` at a different level returns a 400 error. Varying effort for each turn requires adaptive thinking, so either omit the `thinking` field or send `thinking: {"type": "adaptive"}`. Lower effort still gives you less thinking on the easy turns.